If a repository gets Claude Code Review runs that its **Review runs** setting doesn't account for, or if automatic reviews there stop, the setting may not be the only thing in control. **Review runs** is the per-repository choice of how often pull requests are reviewed, but both of these behaviors are possible in a repository that has a Claude Approvals policy file.